"A Friday recap that reads like a Monday brief is a Monday brief sent on the wrong day." The difference lies in how each report opens. An end-of-week recap starts by comparing what actually happened with what was expected, while a start-of-week brief starts from the commitments for the week and the one most important action. One skill produces both documents through its Monday and Friday presets: business-pulse, in Anthropic's Small Business plugin.